**What redirect URI do I register for the MCP Inspector web app? I assumed it was always the same fixed address, but mine seems to change.**

It follows the origin of the page. The web client's OAuth callback is `<origin you opened the Inspector at>/oauth/callback`, which by default is:

```
http://127.0.0.1:6274/oauth/callback
```

The main app server already has an HTTP listener, so it receives the callback itself. Your value changes because opening the MCP Inspector at `localhost` yields a different redirect URI than opening it at `127.0.0.1`. Authorization servers need an exact match with your registration, so copy the value from the **Redirect URI** field in Server Settings, and keep opening the Inspector at the same origin.